**Q: I inherited a self-hosted Managed Agents deployment whose config lists `ANTHROPIC_BASE_URL` and `ANTHROPIC_WEBHOOK_SIGNING_KEY`. What do they do, and which machine gets which?**

You set both variables yourself, and they belong to hosts with different roles in a self-hosted Claude Managed Agents (beta) deployment.

`ANTHROPIC_BASE_URL` goes on the worker host, the machine running the worker that serves your environment's queue. It overrides the default API endpoint. It's optional, so leave it unset if the default endpoint is what you want.

`ANTHROPIC_WEBHOOK_SIGNING_KEY` goes on a webhook handler host, the machine that receives webhooks. Its purpose is to verify incoming webhook payloads.